**`cited_text` and token counts in the Claude API**

`cited_text` is the field in a Claude API citation that holds the quoted passage from a document. It is provided for convenience and does not count toward output tokens. When a response containing it is passed back in later conversation turns, the field is not counted toward input tokens either. On models that support citations, such as `claude-opus-5-6`, the model internally outputs citations in a standardized format, which is then parsed into the cited text and document location indices.